Jonas maintains an open-source library and wants to finish a cross-file refactor that many agents began earlier in Claude Code. He asks Claude to pick it up and gets a short error: `nothing to resume`. He retries, hoping it will simply begin again, and gets the same message.

The refactor is a dynamic workflow, a JavaScript script that coordinates subagents and saves each agent's result so a run can be replayed. When Claude relaunches an earlier run and Claude Code finds no saved results for it whatsoever, the relaunch fails with that error. Claude Code does not fall back to starting over automatically. This holds for local sessions and cloud sessions equally.

Jonas needs a different request: he asks Claude to start the workflow over as a new run.